**We marked one of our custom tools `always_ask`, and later added it to `allowedTools` to quiet it down. It still prompts. How do we stop that?**

An `allowedTools` entry can't do it. In the Claude Agent SDK for TypeScript, when a custom tool's `permission_policy` is `always_ask`, no allow rule approves its calls. You can decide each call in your `canUseTool` callback, or change the policy mid-session so the calls stop arriving there.

The permission mode matters as well. In `auto`, `plan`, and `bypassPermissions` mode, an `always_ask` call can in certain cases be approved before the callback runs, so your callback may not see every one. In `dontAsk` mode, Claude Code denies these calls.